To avoid configuring each route, a developer on a farm-management app wrote a detector for Claude API list responses: if `has_more` is present, paginate by ID, and otherwise follow a cursor. One endpoint returned both `has_more` and `next_page`, and the detector picked the wrong branch.

The presence of `has_more` does not identify the scheme. Message Batches, Models and several Admin API endpoints return it with `first_id` and `last_id`, and they take `after_id`/`before_id`. Some endpoints on the `page` cursor scheme, the one most Claude Managed Agents (beta) lists use, also include a `has_more` boolean alongside `next_page`. Those are still `page`-scheme endpoints, where the `next_page` value is sent back in the `page` query parameter.

Because the fields vary, the app should look up each endpoint's reference page and record which pagination fields that route uses.